**What the Navan plugin for Claude covers**

The Navan plugin for Claude handles both travel tasks and data questions, according to its Claude marketplace listing. On the travel side, the listing says users can book and manage travel. On the data side, it says they can query and analyze transactions, reimbursements, cards, receipts, policies and bookings, and it ends that list with "and more." The description closes with the words "All via Claude."